Brad Medairy, president of national cybersecurity at Booz Allen, was quoted in Anthropic's November 30, 2026 announcement of Claude Mythos 5.2 in AWS GovCloud (US). “To ensure U.S. advantage against adversaries, it’s critical that the government can use cyber models to proactively harden against rapidly evolving threats,” Medairy said. “Our research shows that vulnerability discovery remains a clear U.S. advantage over other global models — an important differentiator to maintain.”